**We're building a multi-tenant app on Claude Models on Google Cloud (Anthropic managed) and plan a workspace for each customer in one project. Does that wall the customers off from each other?**

It separates their resources, but it isn't an access boundary. On Claude Models on Google Cloud (Anthropic managed), workspaces within one Google Cloud project keep resources apart without limiting who can read, use, or manage them. IAM roles are granted on the project, so each role reaches all of its workspaces.

In a workspace-per-customer design, separation therefore depends on your application sending the right workspace ID. A request names its workspace in the base URL, so check the code that selects the workspace for each customer's requests.